**Q: If I connect Riverside to Claude, Claude can actually read the transcripts of my podcast recordings. Is that right?**

Yes. Riverside, a platform for creating videos and podcasts, has a connector in the Claude marketplace, and its listing says that once connected, Claude can read your transcripts and understand what's in your recordings. The capability depends on the connection being in place. From there, according to the listing, Claude can go on to work on the content for you, for example by finding a moment across your episodes, cutting clips, or drafting show notes and social posts.